**`CLAUDE_CODE_USE_*` provider variables in Claude Code**

Four environment variables correspond to Claude Code's third-party providers:

- `CLAUDE_CODE_USE_VERTEX`: Google Cloud's Agent Platform
- `CLAUDE_CODE_USE_BEDROCK`: Amazon Bedrock
- `CLAUDE_CODE_USE_FOUNDRY`: Microsoft Foundry
- `CLAUDE_CODE_USE_ANTHROPIC_AWS`: Claude Platform on AWS

Usage metrics, error reports and `/feedback` reports are off by default on a provider only when its variable equals 1, for example:

```bash
export CLAUDE_CODE_USE_BEDROCK=1
```

Session quality surveys and the WebFetch domain safety check stay on by default with any of these variables. If a host platform sets `CLAUDE_CODE_PROVIDER_MANAGED_BY_HOST`, metrics default to on.